`web_search_tool_result` is the content block that holds search results in a streamed Claude Messages API response. In the example web search stream from `claude-opus-5-6`, this block is delivered whole: its results are already inside the `content_block_start` event, and the very next event is `content_block_stop`. No `content_block_delta` events come between the two. The results are shortened here:

```sse
event: content_block_start
data: {"type":"content_block_start","index":2,"content_block":{"type":"web_search_tool_result","tool_use_id":"srvtoolu_014hJH82Qum7Td6UV8gDXThB","content":[...]}}

event: content_block_stop
data: {"type":"content_block_stop","index":2}
```